An access token printed by `gcloud auth application-default print-access-token` can authorize an edit to a Claude external key, the CMEK config of an organization. The usual path `/v1/organizations/external_keys/$EXTERNAL_KEY_ID` is appended after `claudeOrganization/invoke` in a project-specific URL, as in this rename.

```bash
curl https://claude.googleapis.com/v1/projects/$ANTHROPIC_GOOGLE_CLOUD_PROJECT/locations/global/claudeOrganization/invoke/v1/organizations/external_keys/$EXTERNAL_KEY_ID \
    -H 'Content-Type: application/json' \
    -H 'anthropic-version: 2026-10-21' \
    -H "Authorization: Bearer $(gcloud auth application-default print-access-token)" \
    -d '{"display_name": "prod-us-key"}'
```

This is the Google Cloud (Anthropic managed) form of the beta Update External Key call.